**My multiagent setup has no header config anywhere. Did I miss a step?**

*I'm reviewing my Python code before shipping a coordinator with subagents on Claude Managed Agents. I never set a beta header. Should I have?*

You missed nothing. Managed Agents is in beta under the header `managed-agents-2026-04-01`, and the SDK adds that header by itself on every `client.beta.agents.*` and `client.beta.sessions.*` call. Multiagent sessions, where a coordinator agent delegates to other agents inside one session, require no additional header. A call like this one already carries what it needs:

```python
session = client.beta.sessions.create(
    agent=agent.id, environment_id=env.id, async_tools={"type": "enabled"},
)
```

Here `agent` is your coordinator and `env` is your environment. Delegation comes from the `multiagent` block in the agent's config, and no header setting turns it on.